While moving a shopping agent's tool server from a laptop to a shared machine, a DevOps engineer changes the listening address so that other machines can reach it. The server refuses the new address.

This is deliberate behavior of storefront-mcp-server in anthropics/commerce-agents, the MCP server that a hosted shopping agent on Managed Agents calls. It refuses any host other than loopback, the machine's local-only address such as the default `127.0.0.1`, unless this variable is set:

```bash
STOREFRONT_MCP_UNSAFE_ALLOW_NO_AUTH=1
```

Setting it is a statement that your authenticating gateway is in front of the server. She should therefore set it only once such a gateway is in place. The relevant module is `commerce_common.mcp_server`. For development, she can leave the server on loopback and reach it through an HTTPS tunnel that terminates there and rewrites the `Host` header to `127.0.0.1:<port>`.